**Q: I just started as a junior analyst and my PM wants me to set up a brand-new thesis using Claude's thesis-tracker skill. What information should I have ready?**

Prepare eight things, because that is what the thesis-tracker skill in Anthropic's anthropics/financial-services repository tells Claude to record for a new thesis:

- the company name and ticker
- the position, Long or Short
- a thesis statement of 1-2 sentences
- 3-5 key pillars, which are the supporting arguments
- 3-5 key risks that would invalidate the thesis
- catalysts, the upcoming events that could prove or disprove it
- a target price or valuation, meaning what the stock is worth if the thesis plays out
- a stop-loss trigger, meaning what would make you exit

The skill's sample statement reads: "Long ACME — margin expansion from pricing power + operating leverage as mix shifts to software".